**Q: Console says "WebVideoSDK is not defined". Why?**

That error, like "ZoomVideo is not defined", means that the global object of the Zoom Video SDK for web isn't available when your code asks for it. The web troubleshooting guide in the partner-built Zoom plugin (anthropics/knowledge-work-plugins) gives two causes. One is a network or an ad blocker blocking `source.zoom.us`, the CDN that serves the SDK script. The other is timing: an ES module loads before the SDK script does. The guide offers two solutions. A self-hosted fallback copy of the script covers a blocked CDN, but only if that is permitted and versions can be kept in sync. A function that waits for `WebVideoSDK` to be defined handles the loading order.